After several rounds of corrections, Kwame, a paralegal at a biotech startup, finally has an NDA review from Claude that his supervising attorney likes. He has started writing the steps down in a notes file so the other reviewers can copy them by hand.

Claude can package the conversation as a skill, a saved workflow it can run again. Kwame stays in the same chat and sends a message like this:

```
Save the way you did this review as a skill named nda-first-review, so any reviewer on my team can run it on a new NDA. Keep every step and its order. The skill must never send, sign, or forward anything.
```

When Claude finishes, he saves the skill. Should skills be off for him, he keeps his first review request and reuses that instead.